After adding a list of alternate models, the engineer behind a ticket-booking voice bot deleted the bot's retry code, assuming that the list would also cover busy periods. On concert release day, callers hit rate limit and overload errors.

The list configures server-side fallback, a beta on the Claude API (header `server-side-fallback-2026-07-01`). It has one trigger: a refusal from a safety classifier. In that case the API retries the request on another model and returns one response. A rate limit error or an overload error on the bot's request to `claude-sonnet-5-5` does not start a fallback, so the error reaches the caller.

The engineer needs to restore the retry logic in the client for rate limit and overload errors. The `fallbacks` field stays in place for refused requests, which are the only ones it handles.